User profile IDs, which attribute Claude API requests to end customers, aren't repeated in API responses, so a successful call doesn't prove attribution. A proxy or gateway can drop the `anthropic-user-profile-id` header, and a code path you overlooked can omit the ID. Logging the ID with each request lets you count end-customer requests that left without it, though logs reflect what you sent and not what arrived. Your account team can confirm what share of your end-customer requests carry an ID.